Complex user queries sometimes span multiple documents. To answer queries of that kind, the LlamaIndex data framework offers `SubQuestionQueryEngine`, and the Claude Cookbooks contain a notebook that helps developers use it. That notebook belongs to the set titled "LlamaIndex <> Claude Cookbooks" in the `third_party/LlamaIndex` folder of `anthropics/claude-cookbooks`, where it is listed under the name `SubQuestion_Query_Engine`.